The statistical-analysis skill from Anthropic's Data Analyst plugin describes four measures of spread. Standard deviation says how far values typically fall from the mean and is used with normally distributed data. Interquartile range (IQR) is the distance from the 25th percentile (p25) to the 75th (p75); it is robust to outliers and suits skewed data. Coefficient of variation (CV) is StdDev / Mean and compares variability across metrics with different scales. Range is max minus min, sensitive to outliers but a quick indicator of the data's extent.